**Q: My lead asked me to find out how Claude Opus 5.5 was tested for safety before we build on it. I'm new to all this. Is there some kind of report?**

Yes, and the term to search for is "system card." The Claude Opus 5.5 system card is the document that covers the safety evaluations for the model and the deployment decisions made about it. It lives on Anthropic's main site:

https://www.anthropic.com/claude-opus-5-5-system-card

Don't confuse it with the similarly named "system prompt," which is the prompt that Claude Opus 5.5 uses on claude.ai and the Claude apps and is published separately in the Claude Platform release notes. For your lead's question about safety testing, the system card is the one to send.